**"Claude is off in channels shared across your Slack workspaces." All of these workspaces are ours, so why the refusal?**

An admin has switched Claude Tag off for channels that span several workspaces inside your Slack Enterprise Grid. With that setting off, mentioning `@Claude` in such a channel can return this notice in place of an answer, even though no outside company is involved.

To get help now, move the conversation to an internal channel that belongs to just one workspace, or to a DM, and mention Claude there. To ask about the setting itself, go to the person who manages your organization's Claude account at claude.ai, who is often someone other than your Slack administrator.